Claude for Foundation Models is the Swift package through which iOS and macOS apps use App Attest, the method that authenticates genuine app installations calling the Claude API directly from the device. Its repository is github.com/anthropics/ClaudeForFoundationModels. The package is in beta, which carries two conditions: it requires the OS 27 betas, and its APIs might change while the beta lasts.